**Q: I'm moving to France and will need to find local help, like a plumber or a shop nearby. Is there something I can add to Claude for that?**

Yes. The Claude marketplace lists a plugin called pagesjaunes, whose purpose is stated in its tagline: "Find the right local professional in France". Its focus is French businesses, which matches your situation. To get it, open the pagesjaunes listing at claude.com/marketplace/plugins/pagesjaunes and use the "Add to Claude" button, which opens in a new tab. That button is how the listing has users add pagesjaunes to Claude.